**Plan permission mode**

Plan, with the settings key `plan`, is a permission mode in the Code tab of Claude Desktop. Claude Code first explores by reading files and running commands, then presents a plan before it begins the work. It suits complex tasks where the approach deserves review up front. The recommended sequence is to start in Plan, approve the proposal, and then change to Accept edits or Manual to carry it out.